**Q: Which tools come with the Clarity AI plugin for Claude? Exact names, please.**

The Clarity AI plugin's marketplace listing shows four tools:

- `search_securities`
- `sfdr20_check`
- `sfdr20_check_by_query`
- `interpret_sfdr20_result`

Three of the four names contain `sfdr20`, matching the plugin's subject: SFDR 2.0, the European Commission's proposed framework. The remaining tool is `search_securities`. The listing describes the plugin as a whole as letting users search investment funds by name, ISIN or CUSIP and get simulated Article classifications, which indicate how a fund may be classified under the November 2025 proposal. Those simulations are based on Clarity AI's regulatory disclosure data and proprietary modelling.